**Design note: carrying MCP over a Unix domain socket**

*Context.* Our Model Context Protocol (MCP) server will be reached through a Unix domain socket and will not be launched as a subprocess. We target specification version 2026-07-28 and need a wire format for this custom transport.

*Decision.* We reuse the format of the stdio transport: one newline-delimited JSON-RPC message per line over a reliable bidirectional byte stream. It works unchanged over Unix domain sockets, TCP connections, or any similar channel, and custom transports built on such streams SHOULD reuse its framing and message rules.

*Rules we inherit.*

- There is no header layer. Protocol version, per-request capabilities, and optional client identity go inline in `_meta.io.modelcontextprotocol/*` fields of the message body, and the method name and arguments sit in their usual JSON-RPC positions.
- All server messages share one channel, with no per-request streams. The client must expect responses (matched by JSON-RPC `id`), notifications about an in-flight request such as `notifications/progress` and `notifications/message`, and notifications for an active `subscriptions/listen` request.
- Cancellation is done by message, because no per-request stream exists to close. The client MUST send `notifications/cancelled` referencing the request's ID. The server SHOULD stop work as soon as practical and MUST NOT send further messages for that request.

*Parts we must define ourselves.* Four aspects of stdio are specific to a subprocess and need equivalents for our channel: launch, `stderr`, shutdown by closing the stream, and process restart.